`MODEL` is the alias that selects which Claude model the Claude Cookbook scheduled repository reviewer runs on. In this Python recipe for the Claude Agent SDK, swapping the alias trades cost against capability. Because the model is pinned in `MODEL`, a change of model is a deliberate edit made by whoever maintains the scheduled job.